`outbound_campaign_contactlist` and `outbound_campaign_contacts` are two distinct resources in the Zoom Contact Center Campaigns scopes, as listed in the granular OAuth scopes reference of the Zoom plugin in Anthropic's knowledge-work-plugins repository. The first covers campaign contact lists: read to get or list them, write to create, update to update, and delete to remove. The second covers the individual contacts on a list, with the same four actions. Creating a contact, for example, requires `contact_center:write:outbound_campaign_contacts:admin`.